**The paginated events listing of a Managed Agents session**

`/v1/sessions/$SESSION_ID/events`, requested with GET, lists the events of a Claude Managed Agents session (beta) for a client that polls. The listing is paginated. Adding the `page` query parameter, with a value such as `page_abc123`, fetches the next page.

```bash
HEADERS=(
  -H "Content-Type: application/json"
  -H "x-api-key: $ANTHROPIC_API_KEY"
  -H "anthropic-version: 2026-10-21"
  -H "anthropic-beta: managed-agents-2026-04-01"
)

curl https://api.anthropic.com/v1/sessions/$SESSION_ID/events "${HEADERS[@]}"

curl "https://api.anthropic.com/v1/sessions/$SESSION_ID/events?page=page_abc123" "${HEADERS[@]}"
```